**The narrowest routing option and its two limits**

Sending every request to exactly one named region is the tightest routing available for Claude on Google Cloud's Agent Platform, and it has two limits. Only Claude Sonnet 4.6 and earlier models are served this way, so newer models need a global or multi-region endpoint. Infrastructure costs for dedicated regional capacity also add 10 percent over global on Claude 4.5 and later models. Developers who need single-region data residency or must meet strict compliance mandates get this behavior from a regional endpoint of Claude Models on Google Cloud (Google managed), at `{region}-aiplatform.googleapis.com`, for example with `"us-east5"`.